**Decision guide: seats, spending and usage data in Claude for Government**

Tenant administrators manage an agency's Claude for Government deployment across every organization. Four pages of the tenant admin portal deal with capacity, money and usage figures, and the right one depends on the task.

| You want to | Go to |
|---|---|
| Hand out seats to organizations | **Seats** |
| See a billing account's balance, or limit spending | **Billing** |
| Look at usage and estimated spend, or download it | **Analytics** |
| Read usage and estimated cost through an API key | **Admin API keys** |

**Seats or Billing?** Each billing account has a pool of seats, and **Seats** distributes that pool among the organizations the account funds. **Billing** deals with the account's balance and with spend caps, which limit how much each organization can draw from the account. **Billing** is one of the tabs that show up in the navigation only when available to your tenant, so you may not see it.

**Analytics or an API key?** **Analytics** breaks down usage and estimated spend by organization, member, product, or model, and offers the figures as CSV downloads. **Admin API keys** lets you create and revoke keys that read usage and estimated cost across organizations. The same tab issues keys that stream audit events for every organization, plus tenant-level activity, to a SIEM (security information and event management) or log management system.

Check the tab's name before planning on a key for cost data. If it reads **Compliance API keys**, its keys stream audit events only.